Hobbyists using an aquarium-planning app ask Claude which fish can share a tank. The app's search tool returns several long care sheets, and that text remains in the conversation for every later request. The Python developer wants it reused across those calls.

Prompt caching fits, and it is switched on for a tool result by adding `cache_control`. The marker is most useful when a tool returns a lot of data, as a document search does, because subsequent API calls can draw on the cache. With the Python SDK's tool runner (beta), the helper that runs tools and manages the conversation, you fetch the result, edit it and append it yourself:

```python
for message in runner:
    tool_response = None
    if message.stop_reason == "tool_use":
        tool_response = runner.generate_tool_call_response()

    if tool_response is not None:
        for block in tool_response["content"]:
            if block["type"] == "tool_result":
                block["cache_control"] = {"type": "ephemeral"}
        runner.append_messages(message, tool_response)
```

Calling `append_messages()` stops the runner from appending the original. Other SDKs differ, and the C# runner currently cannot modify results at all.